At least a week of an engineer's time is the estimate a Claude case study gives for a design system overhaul at Delivery Hero that covered 100 UI (user interface) components. One of the delivery company's teams got the work done in minutes instead, by the case study's account. The tool that team used for the overhaul was Claude Code.